A revised subagent tool description for Claude Fable 5.2 covers three things: what a subagent adds to a session's cost, when delegation is worth it and when it is not, and how to brief a subagent that the model starts. If over-delegation persists, the description can say more about cost in that harness, followed by a test. Anthropic compared versions at `high` effort, and a longer, cost-focused description roughly halved the subagent count relative to a shorter one.